**How do I list chats for just a few named people?**

*We have a legal hold on named custodians in Claude Enterprise and need only their chats from the Compliance API.*

Pass 1–10 `user_ids[]` values to List chats, taking the IDs from List organization users:

```bash
curl --fail-with-body -sS -G \
  "https://api.anthropic.com/v1/compliance/apps/chats" \
  -H "x-api-key: $ANTHROPIC_COMPLIANCE_ACCESS_KEY" \
  -H "anthropic-version: 2026-10-21" \
  --data-urlencode "user_ids[]=user_01WxYzAbCdEfGhJkMnPqRsTu" \
  --data-urlencode "created_at.gte=2025-06-01T00:00:00Z" \
  --data-urlencode "limit=100"
```

A user-filtered query always sorts by `created_at`, and adding `order_by=updated_at` produces a 400 error. Paging works in both directions, through `after_id` and `before_id`. The response holds chat metadata, so fetch each chat's content from its messages endpoint.